Rosa runs IT for a veterinary clinic. She has asked a typical AI assistant for help renaming hundreds of scanned files, and it gave her a script in text form that she then had to save, run and debug herself.

Most AI assistants work that way: text goes in and text comes out. Claude Code, an agent that runs in the terminal, is built around tools, which are the backbone of how agents work. A tool is a capability Claude Code can invoke, such as reading a file. Tools let it determine when to execute code to get closer to completing a task. Rosa can describe the renaming job in a prompt, and Claude Code can act on the files and check the outcome, asking for approval where her permission mode requires it.